A charity's donation platform accepts commits from several volunteer groups, and its maintainer worries that one of them could leave directions for an agent in the repository. She finds a switch that appears to turn such directions off and considers the matter closed.

The switch is `git.repository_skills` in self-hosted Claude Managed Agents, and it does less than she hopes. Setting it to `false` only stops the server from pointing agents to a repository's skills, the contents of its `.claude/skills` directory. Those skills remain in the clone, and agents can always read them.

Anyone who can commit to the repository can therefore instruct the agent through that directory, whatever the setting's value. Her actual safeguard comes earlier: checking who can commit before she attaches the repository to a session.